**Set `display` to `"titles"` on the Claude Messages API, got a 400. What's missing?**

Check the beta header first. Thinking titles, the short status lines that stream while Claude thinks, are in beta, and `"titles"` returns a 400 error when the request lacks the header. Three things are needed together:

1. Stream the request.
2. Set `thinking.display` to `"titles"`.
3. Send the beta `thinking-display-titles-2026-12-01`.

The beta goes on each request, not just the first one in a conversation. In the Python SDK, pass these two arguments to `client.beta.messages.stream`:

```python
betas=["thinking-display-titles-2026-12-01"],
thinking={"type": "adaptive", "display": "titles"},
```